**Download Plugin Version Archive (Claude API, beta)**

Download Plugin Version Archive is a beta endpoint of the Claude API that downloads one Plugin version's `.zip` archive, exactly as stored. The path names the Plugin and the version and ends in `/content`. Downloads of Plugins from members' personal plugin marketplaces can be recorded on the Compliance API activity feed.

```http
GET /v1/organizations/plugins/{plugin_id}/versions/{version}/content
```